**payroll-prep: stage in Gusto, let the owner submit**

The payroll-prep skill in Anthropic's Small Business plugin tells Claude to stage a payroll run in Gusto, meaning set it up without sending it, then tell the owner it is ready and let the owner press submit. This holds even when the owner has already said yes to the run sheet. Once direct deposit is submitted it is very hard to reverse, and the employee can see the reversal. Claude is also told to explain why it stops there: the gap between staging and submitting is the last free chance to catch something.